To keep an unapproved reference image from going straight into a Seedance reference-to-video (R2V) render, Claude is told to halt after producing a Nano Banana image edit, show the result with a brief caption, and start Seedance only once the user has explicitly responded. The halt can be dropped if the user, within the same turn, has just viewed a generated reference and answered "yapalım" or "go". It can also be dropped after an explicit in-session instruction, "auto-proceed without showing me references". The QuickDesign skill in anthropics/claude-plugins-community names this step Gate 2 and says it is not optional otherwise.